A parking-reservation app has a "Check the login code" entry in its admin menu. An agent session already exists when the entry is clicked, and the developer must now pass it a one-line instruction.

In Claude Managed Agents, text reaches a session as an event of type `user.message`. The TypeScript SDK sends events with `client.beta.sessions.events.send`, which takes the session ID first and an object with an `events` array second:

```typescript
await client.beta.sessions.events.send(session.id, {
  events: [
    {
      type: "user.message",
      content: [{ type: "text", text: "Review the auth module" }],
    },
  ],
});
```

The `content` field is an array of blocks, and the instruction sits in a block of `type: "text"`. The session's event stream should be open before this call, since it delivers only events that occur after it opens. If the job were one checkable deliverable, `user.define_outcome` would be the default kickoff instead.